"How much of this checklist can become code?" asks the IT lead at a brewery group, whose onboarding document for Claude in Slack runs to a page of manual steps.

Part of it can. The Anthropic Terraform provider has three resources for Claude Tag, whose API is in beta and limited to Claude Enterprise organizations:

- `anthropic_beta_claude_tag_slack_channel` covers a channel's setup, settings and removal.
- `anthropic_beta_claude_tag_slack_workspace` covers a Slack workspace's settings.
- `anthropic_beta_claude_tag_bundle_target` manages a Bundle target, which attaches a Bundle to a channel or workspace.

Two steps stay on the checklist. No resource creates a Bundle, and no resource connects a Slack workspace. Both can be done in claude.ai. For a new taproom, the lead connects the workspace and creates any Bundle there, then uses Terraform to set up channels, configure settings and attach the Bundle.